**Issuer, naming and scope attributes of `anthropic_federation_rule`**

The `anthropic_federation_rule` data source in the Anthropic Terraform provider returns these read-only strings about a federation rule, the rule binding an external OIDC identity to Anthropic:

- `issuer_id` is the tagged ID of the issuer whose tokens the rule accepts.
- `issuer_name` is the issuer's display name at read time.
- `name` is an admin-chosen slug identifier.
- `description` is optional free text.
- `oauth_scope` holds the space-separated OAuth scopes granted on the minted token.